At a growing nonprofit, the operations lead has two complaints: staff lose hours to routine busy work, and every department writes its objectives in a different style. Two Claude-powered features of Asana AI, described in Anthropic's customer story on Asana, target these problems. Smart workflows built with AI Studio let a team build workflows with AI agents and pass off busy work to them. Smart goals helps people draft more effective goals and standardize them across the entire organization. The first feature addresses the repetitive tasks, and the second addresses the inconsistent objectives. Both are built into Asana's interface along with the other Asana AI features.